**Q: Claude Agent SDK, Python: which setting turns on planning-only behavior?**

Set the permission mode to `"plan"`:

```python
permission_mode="plan"
```

This enables plan mode, in which the agent analyzes requirements, proposes solutions and outlines steps in a detailed execution plan, without modifying files, executing commands or making changes.

If your application is headless (non-interactive), note what the Claude Cookbook's chief of staff agent notebook, published September 12, 2025 and configured with `claude-opus-5-5`, reported. The agent would try to call its `ExitPlanMode()` tool, which is only relevant in interactive mode. A follow-up query with `continue_conversation=True` lets the agent execute the plan in context.